**Turn structure in extended thinking**

Under extended thinking, the Claude API's fixed-budget mode set with `budget_tokens`, the assistant turn in progress has to open with a thinking block. If it doesn't, the API turns thinking off for that request and serves it without reporting an error. Two things cause this: application code that removes the thinking block while running a tool loop, and a request that ends with a prefill. Returning the assistant turn whole, thinking block first, is the fix.